Headstart, an AI-native software development company, changed how it handles large codebases when Claude's 200K context window was released. A context window is the amount of material a model can take in at once. According to co-founder Nicole Hedley, quoted in Anthropic's case study on Headstart, the team removed its whole RAG (retrieval-augmented generation) system and placed the content in the context window instead. She said accuracy rose from 60 percent to 98 percent and called the result "quicker, cheaper, better, everything."